**The recommended legal research memo prompt**

The recommended Claude Cowork prompt for a legal research memo reads:

```
Research this question. Surface the relevant case law and regulatory guidance via Thomson Reuters and draft a research memo: question presented, short answer, the discussion grouped by authority, and a list of open issues. Cite every proposition to the source you relied on.
```

It tells Claude where to search, which four parts the memo needs, and that each proposition must carry a citation.